**Q: What happens in the invention-intake memo if the invention was already made public a few months ago?**

It gets flagged as urgent at the top. The invention-intake skill, in the ip-legal plugin of Anthropic's claude-for-legal repository, applies this in two situations: a public disclosure in the US within the past year, or any public disclosure when foreign rights are in scope. Claude is told to give the bottom-line verdict and then this line: "Time-sensitive — US bar runs [date], foreign rights already at risk." The US bar refers to the end of the one-year grace period after disclosure. The skill calls this the kind of finding that "a lawyer needs to see in the first three seconds."